**Q: I'm fetching one specific version of an organization plugin with Anthropic's TypeScript SDK, and I also want its content. I pass the plugin ID first, the same as when listing versions, right?**

Not for these two calls. In the Anthropic TypeScript SDK, `retrieve` and `download` on `client.organization.plugins.versions` both take the version as the first argument, not the plugin ID, even though the plugin ID comes earlier in the URL:

```ts
// GET /v1/organizations/plugins/{plugin_id}/versions/{version}
await client.organization.plugins.versions.retrieve(version, { ...params });

// GET /v1/organizations/plugins/{plugin_id}/versions/{version}/content
await client.organization.plugins.versions.download(version, { ...params });
```

`retrieve` returns a `PluginVersion`. `download` requests the `/content` path and returns a `Response`, so it is the one to use for the content. The plugin-ID-first order that you remember belongs to `versions.list` and `versions.create`.